The performance dimension of the code-review skill, part of the Engineering plugin in Anthropic's knowledge-work-plugins repository, has six items. They are N+1 queries, unnecessary memory allocations, algorithmic complexity (with O(n²) in hot paths as the stated example), missing database indexes, unbounded queries or loops, and resource leaks. Performance sits alongside security, correctness and maintainability as one of the four dimensions the skill applies to a code change.